About 26 requests a second is enough to saturate one Claude apps gateway replica on default settings when the average request stays open for 10 seconds. The figure comes from dividing 256 by 10. An operator can estimate the same threshold for other traffic by taking the replica's cap and dividing it by the mean time in seconds that requests remain open. The cap in this calculation is the concurrent upstream request limit, the most requests a replica sends upstream at the same time.